Getting started with Claude in Microsoft 365 Copilot begins with an action by an organization's admin, who enables access to Anthropic models. The launch article that Anthropic published on September 24, 2025 identified the place where the admin does this as the Microsoft 365 admin center.